A backend developer set up a Claude Code check in which a subagent runs her test suite before Claude stops. The suite takes about a minute and a half, and the check keeps timing out before it reports anything.

Hooks that rely on a Claude model have short default timeouts. A `prompt` hook, which makes a single LLM call, gets 30 seconds. An `agent` hook, the experimental type that spawns a subagent with tools, gets 60 seconds, or 30 seconds on `UserPromptSubmit`. Her suite outlasts the 60-second default.

Either default can be overridden per hook with the `timeout` field, in seconds:

```json
{
  "type": "agent",
  "prompt": "Verify that all unit tests pass. Run `npm test` and check the results. $ARGUMENTS",
  "timeout": 120
}
```

That gives the subagent two minutes. It still needs an allow rule such as `Bash(npm test *)` to run the tests.